**`anthropic.advisor`: checking `agent_name` and `from_agent_name`**

`anthropic.advisor` is the reserved name that identifies advisor consultations among the thread events of Claude Managed Agents (beta). Its location depends on the event. On thread lifecycle events it is the value of `agent_name`, and on the delivery of the advice it is the value of `from_agent_name`. The event types themselves are the same thread events that other threads in the session emit.